An editor checking a competitor report notices that one drug's paragraph has no response rate, while another drug's paragraph is full of numbers. He asks whether something is missing.

The asset-comps synthesis phase, in the anthropics/life-sciences GitHub repository, places figures on purpose. If a drug has a row in the Main rivals table or in a category table, its paragraph doesn't repeat that row's figures. It says what they mean for the subject asset, the drug the map is about, and adds only figures the row leaves out, such as durability, a subgroup or another adverse event rate. If a drug has no such row, its paragraph carries all the figures.

One exception applies. Some programs share a single group row in the Main rivals table; their figures go in each program's own row in the Pipeline table, not in the group's paragraph.